After copying a file path out of Windows Explorer into her Claude Code settings, Meera, a front-end developer, sees nothing at the bottom of the interface. No error appears either. Her path looks like `C:\Users\username\script.mjs`, and Git Bash is installed on her machine.

The backslashes are the likely cause. Claude Code's status line, the customizable bar filled by a script's output, runs its `command` through Git Bash on Windows when Git Bash is installed. Git Bash treats unquoted backslashes as escape characters, so the path reaches the script runner with its separators removed. The command then fails without a visible error.

Meera should write file paths in the `statusLine` `command` string with forward slashes, such as `C:/Users/username/script.mjs`. The `~` shorthand works as well and expands to her Windows home directory:

```json
{
  "statusLine": {
    "type": "command",
    "command": "~/.claude/statusline.sh"
  }
}
```